**We share skills between Claude Code plugins with symlinks. I assumed `claude plugin validate` follows them like any other path. Why the warnings?**

It doesn't follow symlinks inside the directory you name, and the warnings tell you what went unchecked. The behavior depends on where the link sits:

* **A linked `skills`, `agents`, or `commands` directory under the plugin or `.claude` root**: Claude Code warns that nothing in it was read.
* **A linked entry inside a `skills`, `agents`, or `commands` directory**: Claude Code skips it and warns, per directory, how many entries it skipped that a session would load.

In both cases the linked content wasn't validated in that run. If you use `--strict`, remember that it treats warnings as errors.